**What is a federation rule, in plain terms?**

Q: I'm new here and inherited something called a "federation rule" in our Claude API organization. What does it actually do?

A: It is an authorization rule that ties an identity from outside Anthropic, specifically an external OIDC identity, to Anthropic. In the Claude API it is represented by the `BetaFederationRule` object. The rule does two things: it evaluates its match conditions, and it mints an OAuth access token for the target it resolves to. A rule named `prod-deploy-pipeline`, for instance, can have a service account as its target. The token it mints is scoped to a single workspace in which the rule is enabled.